**What does the AWS region on a Claude Platform on AWS workspace actually determine? A colleague says we should choose it based on where we want inference to happen.**

Your colleague is mixing up two settings. The region a workspace is bound to decides which gateway endpoint you call and where the AWS-side resources are scoped: IAM, CloudTrail and billing. It does not pin where model inference runs. A workspace in `us-east-2` can still have inference routed to any Anthropic-operated data center worldwide under the Global geography.

Inference location has its own control. Set `inference_geo` on each request (supported on Claude 4.6 and later models), or configure a default inference geography on the workspace.